**`Anthropic::Errors::*` reference for Ruby**

`Anthropic::Errors` is the namespace containing every Claude API exception class in the Anthropic Ruby SDK. Its base classes are `APIStatusError` and `APIError`. The namespace is part of the name: write `Anthropic::Errors::RateLimitError`, never bare `Anthropic::RateLimitError`. The specific classes map to failures as follows.

| Class | Failure |
|---|---|
| `BadRequestError` | 400 |
| `AuthenticationError` | 401 |
| `PermissionDeniedError` | 403 |
| `NotFoundError` | 404 |
| `UnprocessableEntityError` | 422 |
| `RateLimitError` | 429 |
| `InternalServerError` | 500 and above |
| `APIConnectionError` | Network |